`workspace_spend_limit_alert_emails_updated` is an activity type in Anthropic's Compliance API feed, available from `GET /v1/compliance/activities`. It records that the email recipients for spend limit alerts were updated for a workspace. The activity has an `alert_emails` field, which is an array of strings, and a `workspace_id` string. Both are optional and can be null. The schema calls the object `WorkspaceSpendLimitAlertEmailsUpdated`.